A trade journalist is writing a roundup of large IT firms that have teamed up with AI companies, and she wants to know whether HCLTech has a formal tie to the maker of Claude and how high it ranks. It does. On October 21, 2026, Anthropic announced that it was partnering with HCLTech, a global technology company, and that HCLTech had become a Global Premier Partner in the Claude Partner Network, Anthropic's network of partner companies. Global Premier is the top tier of that network. For her entry, she can give the date, the tier, and the substance of the deal as announced: HCLTech would build agentic solutions on Claude for clients, embed Claude in HCLSoftware products, and integrate Claude and Claude Code into AI Force, its platform for running IT services for clients.